At month end, a property-management portal asks Claude to write hundreds of maintenance summaries, and any failure pages the on-call engineer with the same alert. She wants to know at a glance whether the portal sent too many requests or the service was overloaded.

The Anthropic PHP SDK's `APIStatusException`, fully named `\Anthropic\Core\Exceptions\APIStatusException`, exposes a `->type` property for programmatic error classification. It lets code tell Claude API errors apart, for example a `"rate_limit_error"` from an `"overloaded_error"`. Other types exist, so a default branch is needed.

```php
try {
    $message = $client->messages->create(
        model: 'claude-opus-5-6',
        maxTokens: 16000,
        messages: [['role' => 'user', 'content' => $ticketNotes]],
    );
} catch (\Anthropic\Core\Exceptions\APIStatusException $e) {
    $alert = match ($e->type?->value) {
        'rate_limit_error' => 'Rate limited',
        'overloaded_error' => 'API overloaded',
        default => 'Other API error',
    };
}
```